SDK 1.64.0 is the version threshold for header-free Files API access in Ruby. The Files API, which lets an application upload files to Claude Platform and reference them in messages by ID, is out of beta. On version 1.64.0 of the Anthropic Ruby SDK or any later release, its methods are called on `client.files`, and the requests carry no beta header.